When **Plugin submissions** in the Claude Console shows an earlier directory submission with no **Withdraw** button, the developer shouldn't begin a fresh submission in the developer portal at claude.ai/directory/manage. Any portal draft covering the same repository and folder has to be deleted before going further. The developer then asks to have the Console submission moved into the portal by writing to `directory@anthropic.com`.